How often Claude Code may finish a step after a five-hour session limit cuts in mid-response depends on the subscription. Max users can receive that extension at each five-hour limit, as long as they stay within the weekly limit, and Ultra accounts with a temporary limit follow the Max behavior until the limit is lifted. For Pro users it happens at most once in each weekly usage period. A verified Ultra account never needs it, having no five-hour limit. The extension is the wrap-up allowance, and since its rollout is gradual, an account may not have it yet.